**Q: As a data steward, my understanding is that the Collibra plugin in the Claude marketplace can both add and remove classification matches. Have I got that correct?**

That's correct. The listing says Collibra's MCP server, which links AI assistants to an enterprise data intelligence platform, can "manage data classifications," and its tool list has one tool for each action:

```
add_data_classification_match
remove_data_classification_match
```

These two are the only tools among the 24 listed that have "classification" in their names. Data stewards are also one of the audiences that the listing names, since it calls the server governance-aware and built for data stewards, analysts and engineers.